"Write up the outage" was Tomás's first attempt at a request, and he could see it left out the inputs, the audience and the format. He is the on-call support manager and needs a document that customers will read.

Claude Cowork's incident postmortem workflow uses a fuller prompt, shown here for incident INC-4417:

```
Draft the customer-facing incident review for INC-4417. Pull the war-room thread, tickets from the impact window, deploys from the prior 24 hours, and direct customer quotes. Reconstruct the timeline, quantify how many customers were impacted and for how long, and write the first cut in our template with recommended remediation owners.
```

The first sentence names the document and its readers. The second lists what to gather, including the war-room thread where the team coordinated. The third sets the deliverables: a timeline, impact numbers and a first cut in the team's template. Tomás substitutes his own incident ID.